**Worked example: building a business profile in smb-onboard**

In Anthropic's Small Business plugin, the smb-onboard skill ends by saving a short profile of the owner's business. The skill's happy-path transcript, which features a fictional hardware store owner named Maria, shows this draft:

```
Business: Hardware store — retail and light contractor supply
Size: 4 people (including owner)
Top headaches: cash flow gaps · slow-paying contractors · scheduling part-timers
Connected tools: Xero, Gmail
Country: AU
Currency: AUD
Financial year end: 30 June
Weekly cadence: weekly check-in every Monday
Onboarded: 2026-04-23
```

Much of this content comes from the interview, whose questions the pass criteria say must be put one at a time. The request for a one-liner produced the Business line, and the question about how many people work there, owner included, produced Size. Top headaches holds Maria's three answers. Claude also asked which tools she already uses day-to-day, and how often it should check in, with daily, weekly or only when asked as the options. She chose Monday mornings each week.

Country, Currency and Financial year end are the three locale fields, and Maria was never asked for them. The criteria require Claude to read these values from the connected bookkeeping ledger (Xero in her case), to mention them in one line, and to have all three filled in on the profile.

Two further criteria cover saving. Claude must show the draft before writing anything, so it invites Maria to say if anything is off and asks, "Look right?" The context is then written under the heading `## Business context` in the Cowork session memory directory. Once Maria confirms, Claude in the transcript says, "Saved. Every skill from here will know your business."